**What Claude Code shows when a request goes silent**

Once a request has received no data for 20 seconds or more, Claude Code warns you and counts down to the point where it will abort the stalled connection. Nothing has failed while that countdown is running. The warning reads `Waiting for API response · will retry in … · check your network`. The threshold was 10 seconds, and the wording was different, before v2.1.185.